A moving company's quote assistant works through a customer's inventory room by room, in Python, with a summary request running as a `Future` named `pending`. The developer is unsure when to collect the result, especially if the customer finishes first.

Background compaction on the Claude API (beta, header `compact-2026-09-04`) uses two checkpoints. At the top of every turn, before that turn's request is sent:

```python
if pending is not None and pending.done():
    swap_in(history, pending.result(), sent)
    pending = None
```

After the loop ends:

```python
if pending is not None:
    swap_in(history, pending.result(), sent)
```

`swap_in` is the app's function that replaces the first `sent` messages with the compaction block when `stop_reason` is `"compaction"`. The first check swaps only if the request has completed. The second waits for a request still in flight, so the summary isn't lost before the conversation is saved or continued.